Signing in with Claude gives an application a login option built on the accounts that Claude users already have, so those users can become the application's users. People can sign up or sign in from two places: the developer's connector in Claude, or the developer's app or website. This Claude Platform feature is a Beta Service. Its endpoints, parameters, and behavior can change during the beta, and it might not be suitable for production use.